Devon maintains a mobile app, and three of his pull requests are stuck. One has a reviewer's comments waiting, one has a failing test run, and one conflicts with the main branch after a teammate merged first. He currently clears these by hand every morning.

PR Steward covers all three situations once it's on in the repository. It pushes commits to pull requests there to address review feedback. It also attempts to fix failing checks and to resolve merge conflicts. Those two are attempts, so Devon shouldn't assume that every failing check or conflict will be cleared.

How it gets going depends on a setting chosen for each repository. PR Steward either starts by itself or starts when someone asks for it. Devon's app repository could wait for a request while another of his team's repositories starts automatically.